**Agents as building blocks for complex workflows**

Specialized agents can serve as building blocks for complex workflows if each one can both use MCP servers and be offered as an MCP server. That composable architecture was a roadmap item, not yet a delivered feature, when Anthropic's case study on Workato described it. The agents in question were Workato's own, which the company calls Genies.